**Q: Can I recover the text of a cleared Security posture comment from the Activity Feed?**

No, because the Activity Feed record never includes the comment. The comment is the written answer saved with an attestation on the Security posture page in claude.ai, and an attestation records how your organization stands on a security control. What the Activity Feed can hold is a separate record of who attested. That record has its own lifetime: clearing the attestation does not delete it, and neither does replacing the attestation, deleting the account of the person who attested, or deleting your organization. After a clear, the feed may still hold who attested, but it has none of what they wrote.